Tool results under async tools, a Messages API feature of Claude Opus 4.8 and newer models, are classified in two ways. One is timing: a first result is in the `user` message right after the call, and a late result comes at any later point. The other is effect on the call: a running result, which has `status: "running"`, leaves the call open, and a final result, which is any other `tool_result` block, ends it.